**Q: What happens when my chat with Claude gets really long? Does it just stop?**

With code execution enabled, it usually keeps going. Claude has a feature called automatic context management. The context window is the amount of information Claude can work with in a single chat, and when your conversation approaches that limit, Claude summarizes the earlier messages so you can continue with fewer interruptions.

Code execution is the condition to check: automatic context management works only for users who have it turned on. Also, long chats that trigger summarization use more of your usage limit, and rare cases such as a very large first message can still run into context limits.